**GraphQL variable types for TRES Finance exports**

The variable types for TRES Finance export queries, as given by the tres-report-create skill, must be exact. `exportFormat`, `exportName` and `currency` are `String`. `outputFormat` is `ReportOutputFormat`, not `String`. `timestamp_Gte` and `timestamp_Lte` are `DateTime`, not `String`. `identifier_In`, `children_Asset_AssetClass_In` and `children_BelongsTo_In` are `[String]`, not `[ID]`. A Transaction Ledger export declares them this way:

```graphql
query($limit: Int, $offset: Int, $timestamp_Gte: DateTime, $timestamp_Lte: DateTime,
      $exportFormat: String, $exportName: String, $currency: String, $outputFormat: ReportOutputFormat) {
  transaction(limit: $limit, offset: $offset, timestamp_Gte: $timestamp_Gte,
              timestamp_Lte: $timestamp_Lte, exportFormat: $exportFormat,
              exportName: $exportName, currency: $currency, outputFormat: $outputFormat) {
    results { id }
    totalCount
  }
}
```